**Worked Example: Looking Into a Slow Query With the MongoDB Atlas Plugin for Claude**

Suppose a developer has added the MongoDB Atlas plugin from the Claude marketplace and notices that a report built on an orders collection has become slow. The features named in the plugin's listing could be combined as follows.

*Ask for performance advice.* The developer asks Claude what is slow in the cluster. The plugin draws on the Atlas Performance Advisor, which supplies three kinds of output: index suggestions, schema recommendations and slow query analysis. The matching entry in the tool list is `atlas-get-performance-advisor`.

*Look at the collection.* Before acting on a suggestion, the developer asks to see how the collection is structured and which indexes already exist. The tool list includes `collection-schema` and `collection-indexes`, along with `aggregate` and `aggregate-db` for aggregations. It also includes `atlas-list-alerts`, and `atlas-load-sample-dataset` for someone who wants sample data to work with.

*Check the documentation.* If a recommendation is unfamiliar, the developer asks Claude to look it up. The plugin searches MongoDB knowledge by querying the assistant knowledge base, which offers official MongoDB documentation and expert guidance.

*Make the change.* Creating indexes is one of the plugin's data features, so the developer can ask Claude to add the suggested index. The same feature group covers creating collections and inserting, updating or deleting documents.

*Run the query again.* Finds, aggregations and counts can all be run through the plugin, so the developer can rerun the report's aggregation without leaving Claude.